A professor taking over an immigration clinic opens the configuration file his predecessor left and wants to know how it is laid out and who wrote it. The file is a practice-area guide produced by `/legal-clinic:build-guide`, a skill in the legal-clinic plugin of Anthropic's claude-for-legal repository.

Such guides follow one template with five sections: Intake, Pedagogy posture, Review gates, Cross-plugin checks, and Local rules and jurisdiction. Above them sits a header:

```markdown
# Practice-area guide: [Practice area]

**Last updated:** [date]
**Authored by:** [supervising attorney name from CLAUDE.md]
```

The header gives him the date the guide was last updated and the name of the supervising attorney, which the skill takes from the plugin's CLAUDE.md file. From there he can go to whichever of the five sections he needs.